**Q: I'm writing error handling for credentials in the Claude API beta. Which credential-related error codes exist?**

The Claude API's Beta reference defines error details objects for seven credential-related codes:

- `credential_already_exists`
- `credential_auth_required`
- `credential_host_in_use`
- `credential_host_not_allowed`
- `credential_host_restricted`
- `credential_limit_exceeded`
- `credential_read_only`

Each code is the fixed `error_code` value of its own type; for instance, `BetaCredentialHostRestrictedErrorDetails` has `error_code: "credential_host_restricted"`. Two of the host codes differ in cause. `credential_host_not_allowed` means that the request includes a host that no credential may reach. `credential_host_restricted` means that the organization has a network rule that blocks requests to a host in the request or requires approval for them.